**Noticing when organizations join or get deleted**

*We keep a cached list of the organizations under our parent, and I'm worried it'll drift. What's the recommended way to keep up with changes?*

With the Claude Compliance API, call `GET /v1/compliance/organizations` again periodically. On every pass, walk all pages: while `has_more` is `true`, send the `next_page` token back unchanged as the `page` parameter.

The Activity Feed gives you a second view, since it surfaces membership events under these activity types:

- `org_deletion_requested`
- `org_deleted_via_bulk`
- `org_parent_join_proposal_created`
- `org_join_proposal_decided`

Relisting shows which organizations the key covers at that moment, and those activity types show the related events.